A museum's membership and giving manager has four questions before her planning meeting. Did this spring bring in more than last spring? Who gives the most? Are repeat donors staying? Where do the gifts come from? Fundraise Up's listing for Fundraise Up for Organizations, a plugin in the Claude marketplace, describes a capability for each. It says users can compare giving across periods, which covers the two springs, and discover their top supporters. It says they can track recurring giving and retention, which speaks to whether donors stay. For the last question, the listing says users can see which campaigns, countries and traffic sources drive donations. The plugin works by connecting an AI assistant to the organization's fundraising data, according to Fundraise Up, so she would put these questions in the chat.